**Q: Thin research results on a cited authority in `/demand-received`. What choices do I get?**

Four. The `/demand-received` skill in the claude-for-legal litigation-legal plugin has Claude first state how many results came back and from which tool, using the wording "The search returned [N] results from [tool]. Coverage appears thin for [cite / doctrine]." The lawyer can then (1) broaden the search query, (2) try a different research tool, (3) search the web, or (4) leave the `[SME VERIFY]` flag on the citation and stop. Choosing the web has a condition attached: those results are tagged `[web search — verify]` and should be checked against a primary source before anyone relies on them.